A travel-booking site has an itinerary page that sometimes loads slowly. The page's Go handler queries a database, fetches prices and asks Claude for a trip summary. An engineer wants the Claude requests to show up in the team's traces, and he is wrapping each call in hand-written timing code.

The Anthropic Go SDK has OpenTelemetry tracing that fits this need. A span is the record of one operation in a trace, and the SDK emits one for every request that it sends. The condition is that the application has registered an OpenTelemetry tracer provider, the component that application code uses to create spans.

The engineer's task is therefore to register a tracer provider in the booking service and set up delivery of the spans to the team's observability platform. He does not need to create a span around each `client.Messages.New` call himself.